A revoked certificate authority (CA) on a Claude Enterprise MCP tunnel stops traffic instantly for any install that still depends on it, and requests on those installs fail. Two routes restore service: an Owner adds the CA again, or the engineer replaces it. The first route has a firm limit. When the CA's key could be exposed, it must never be added back, which leaves replacement.